As a Claude Platform feature, progress updates suit two kinds of agent interface. One kind falls silent while a long series of tool calls runs. The other needs a status line for every step but should keep reasoning off the screen. A progress update is a short note, written between tool calls by supported models such as Claude Opus 5.6, about what was found and what comes next. Showing the notes takes `thinking.display: "updates"` on the Messages API along with the `thinking-display-updates-2026-08-18` beta.